A developer at a travel company has a working TypeScript importer for classic Claude project statistics. He points it at the endpoint for the newer kind of project, and his ID check rejects every row while the conversation column comes out empty.

In the Claude Enterprise Analytics API, `/v1/organizations/analytics/projects` covers the new projects experience, where a project is one ongoing conversation with a thread for each task. Its rows differ from classic ones. The `project_id` begins with `chan_` where classic IDs begin with `claude_proj_`, and `distinct_session_count` takes the place of `distinct_conversation_count`.

His request-building code can mostly stay, because the endpoint accepts the same query parameters as the classic one, `/v1/organizations/analytics/apps/chat/projects`. Its `project_id` filter takes only `chan_` IDs. He loosens the prefix check, reads the session field, and keeps classic IDs out of that filter.